Porting Android 2D apps, upgrading SDK versions, designing VR/MR experiences, building WebXR apps, arranging multiple windows and building app UI are tasks that each have an agent skill: in that order, `hz-android-2d-porting`, `hz-api-upgrade`, `hz-immersive-designer`, `hz-iwsdk-webxr`, `hz-metavrx-layout-sdk` and `hz-metavrx-ui-set`. They are listed together with Metavr, a component marked as running on the user's own computer. All of them are included in Meta VR, the Claude marketplace plugin for Meta VR and Horizon OS development.